A team runs a recipe assistant whose backend services are written in four languages. Each service lets Claude call a lookup tool, and each team wants to adjust what the tool returned before Claude reads it.

The tool runner, a beta helper in the Claude SDKs that runs tools and manages the request/response loop, allows tool results to be modified before they go back to Claude. A typical change is adding `cache_control`, which enables prompt caching on the result. The method depends on the language:

- **Go and Java:** set the cache field on the inner content block that the tool returns.
- **PHP:** build the `tool_result` yourself and add it with `pushMessages()`.
- **Ruby:** edit the last entry of `runner.params[:messages]` after `next_message` returns.

The C# runner currently has no hook for altering results.